Two separate questions describe any Claude Code setup. The first asks where file edits and shell commands actually happen, and the machine that answers it is called the execution environment. The second asks where the person types prompts and reviews what Claude has done, and that surface, for example the terminal or the desktop app, is called the interface. Keeping the terms apart explains how code can run on one's own machine while being controlled from a browser.